The Artifacts tab in Claude is where outputs live on paid plans. An artifact, meaning something made with Claude such as a doc, deck, design or dashboard, is saved there and isn't tied to the conversation that created it. A user can come back to it later, keep editing it and share it with others. The conversation is the place for creating, and the tab is the place the results are kept. The Free plan works differently: there, an artifact stays with the conversation that created it.